Stephanie Arend, Data Analytics Manager at Montgomery County Food Bank, described in Anthropic's case study what surprised her most about Claude Fable. To her it felt like the first model that didn't just respond to a question or task with an answer. She said it gave her "a runway to bigger ideas and angles I hadn't even considered."